**Can I see whether people are approving Claude's edits in Office one by one or just letting them through?**

Yes, if Office agents send telemetry to your custom OpenTelemetry collector, an option for Claude Enterprise organizations and for direct-provider deployments (Amazon Bedrock, Google Vertex AI, or a gateway). The `agent.tool_execution` span, emitted once per tool call, has a `tool.accept_decision` attribute that records how the permission decision was made. It takes three values:

- `manual`: the user approved this specific action.
- `auto_accept`: the user had granted standing approval earlier.
- `deferred`: the action was queued for later review.

Counting spans by this attribute lets you audit approval patterns across your organization, such as how many actions ran on standing approval compared with explicit approval.